`listSessions()` and `getSessionInfo()` are functions in the Claude Agent SDK for TypeScript for browsing past sessions. Version 0.2.53 added `listSessions()`, which discovers and lists earlier sessions with light metadata. Version 0.2.75 gave it an `offset` option for pagination. The same 0.2.75 release introduced `getSessionInfo()`, a metadata lookup for one session identified by its ID, with an optional second argument for options:

```ts
getSessionInfo(sessionId, opts?)
```